For work on Atlas clusters from Claude, the tool names cover creating, inspecting, listing, pausing or resuming, and upgrading. Creation has two entries, `atlas-create-cluster` and `atlas-create-free-cluster`. The remaining four are `atlas-inspect-cluster`, `atlas-list-clusters`, `atlas-pause-resume-cluster` and `atlas-upgrade-cluster`. These six tools belong to the MongoDB Atlas plugin, which the Claude marketplace offers for managing MongoDB Atlas resources and reading and writing cluster data.